**Aren't hooks just for logging after the fact?**

*I assumed hooks in the Claude Agent SDK only tell me what already ran. Can they really stop anything?*

They can. Hooks are callbacks that fire at specific points in the agent loop, and they are able to audit, block, or transform a tool call before it executes. `PreToolUse` fires ahead of a tool and is commonly used to validate inputs or block dangerous commands. If it rejects a call, the tool never runs and Claude gets the rejection message instead. The after-the-fact hook you have in mind is `PostToolUse`, which fires once a tool returns. Both events are supported in the Python and TypeScript SDKs.

When you need tighter control over an agent, use hooks together with permissions, which lock down tool access.